**Four mistakes to avoid in a hand-built Resumable Messages client**

Resumable Messages, a beta feature of the Claude API, let one assistant turn run over several requests. When a response pauses, the API can return a resumption token, and the client uses it to have Claude carry on. Each entry below pairs a wrong assumption with the correct behavior.

*"The header alone turns the feature on."* The opening request has three parts: the `anthropic-beta` header with the value `resumption-2026-10-08`, the user message, and `"resumption": {"type": "enabled"}`. It contains no token yet.

*"Everything Claude produced is in `content`."* A response that pauses at its output limit puts only finished blocks in `content`. The unfinished portion is reported separately in `incomplete_content`, for instance as an `incomplete_text` item. The `stop_reason` reads `max_tokens`, and the token is found in `stop_details.resumption`, whose type is `available`.

*"The half-written text has to go back, or Claude loses it."* Nothing from `incomplete_content` belongs in the next request. The token represents the incomplete block, and the API replays that block on its own. The interrupted text block then arrives in one piece, with the earlier output and the new output together.

*"One follow-up request finishes the job."* A resuming request can pause as well, and several may be needed when the output is large compared to `max_tokens` or the server timeout. The client repeats the same request with the complete blocks in an assistant message and the token in `resumption`. After another pause, it appends the newly completed blocks and swaps in the newest token. The turn is finished when `stop_reason` is `end_turn`.